A research software engineer at a university library already has scripts that open pages and click through an online catalogue. He wants Claude to direct those scripts without throwing away the automation he has written.

The beta classes in Anthropic's Python and TypeScript SDKs, announced on October 7, 2026, fit this case. There is one class for the browser use tool and one for the computer use tool, and using either takes two steps. First, he subclasses it, meaning he defines his own class that inherits from the SDK's class. Second, he adds one method per tool, and each method drives his own browser or desktop automation.

His catalogue work happens in a browser, so he subclasses the browser use class and has his methods call the existing scripts. A colleague automating a desktop application would follow the same steps with the computer use class.